**Q: I inherited a codebase where our Anthropic API calls set `thinking.type` to `between_tools`, and the team wants to upgrade to Claude Sonnet 5.6. A colleague says I should change that to `adaptive` before we switch models. Is that right, and what does `adaptive` do?**

Your colleague is right. Anthropic's changelog of December 21, 2026 advises apps that use `between_tools` to set `thinking.type` to `adaptive` before switching to Claude Sonnet 5.6. The order matters, since Sonnet 5.6 always has thinking on and answers `between_tools` requests with a 400 error. With `adaptive`, Claude Sonnet 5.6 decides for itself how much to reason before it gives an answer. That reasoning is billed as output tokens.